**How to get started with the Brand Voice plugin**

These steps follow the quick start for Brand Voice, Tribe AI's plugin for Claude Cowork that builds brand guidelines from company materials and writes content against them.

1. Install the plugin and open Claude Cowork.

2. Connect at least one platform. Notion is the recommended choice. Its MCP connector is the plugin's discovery backbone: it federates across connected Google Drive, SharePoint, OneDrive, Slack and Jira, and it also stores the guidelines that the plugin outputs.

3. Run discovery, either alone or followed by a company name.

```
/brand-voice:discover-brand
/brand-voice:discover-brand Acme Corp
```

Claude searches your connected knowledge bases automatically. It looks through platforms such as Notion, Confluence, Google Drive, Gong and Slack for style guides, pitch decks, email templates, transcripts and design systems. The strongest brand signals are distilled into a single, current source of truth, grounded in how the company's best people actually communicate.

4. Turn the discovery report into a durable set of guidelines.

```
/brand-voice:generate-guidelines
```

5. Use the enforcement command whenever you create customer-facing content, and put the request after the command.

```
/brand-voice:enforce-voice Write a LinkedIn post announcing our new feature
```

Sales emails, proposals, marketing pages and press releases are written against your guidelines from the start. According to the plugin's README, tone drift and positioning gaps get caught before they reach a prospect or investor.

If you prefer, you can point Claude at specific documents instead. Either way, Claude walks you through the process.